Whether a skill may use a given frontmatter field depends on where the skill is going. A skill that stays inside Claude Code, at whatever level it is stored or as part of a plugin, can draw on the full set of `SKILL.md` fields, including extensions like `when_to_use`, `model` and `paths`. A skill distributed anywhere else has to limit its frontmatter to the fields defined by the Agent Skills open standard, published at agentskills.io.